A fixed port, a lock file, a data file, and background sync are the four things to check in an MCP server meant for Claude Desktop, because a server that uses any of them has to work while other copies of itself are running. Desktop may keep one copy for chat and a second for Cowork and the Code tab at the same time. This multi-copy behavior applies to servers configured in `claude_desktop_config.json`.